**I've sat through a lot of tech training that seemed written by people who had never asked a teacher anything. Is Claude Academy's AI Fluency for K-12 Educators course more of the same?**

It was built on input from educators. The AI Fluency for K-12 Educators course on Claude Academy draws on research with pK–12 educators, and that research covered three things about AI adoption: their actual needs, their concerns, and their aspirations. The research is also only one of the ways teachers influenced the material. Teach For America, which partnered with Anthropic on the course, contributed examples from real classrooms and piloted the exercises with teachers to collect concrete feedback.